**The `org:admin` OAuth access token**

The `org:admin` OAuth access token is the credential that the federation endpoints of Anthropic's beta Organization API require. It comes from one of two places. One is the `ant` login command run with that scope:

```
ant auth login --scope org:admin
```

The other is a workload identity federation (WIF) rule. Admin API keys can't be used in its place on these endpoints.